**How moving one element makes a generated deck unopenable**

A deck that opens fine in PowerPoint can stop opening after a single XML element is moved. In files written by `pptxgenjs`, both masters point at one theme part, and `<p:notesMasterIdLst>` comes directly after `<p:sldIdLst>`. Left in that position, the element causes no problem; relocated, it leaves a deck that cannot be opened. Anthropic's `pptx` skill in the anthropics/skills repository turns this into a rule: never reorder the children of `<p:presentation>`.